**Exercises: configuring tools on Amazon Bedrock**

All four problems concern the beta of Claude Managed Agents on Amazon Bedrock. Solutions follow.

1. An agent must call a ticketing system through MCP. A colleague proposes giving the agent the server's URL and storing the API credentials in a credential vault. What has to change?
2. A request lists web fetch in the agent toolset's `configs` for the sole purpose of disabling it. Predict the response.
3. An MCP toolset runs under the `auto` permission policy. A month later, a tool that closes tickets is added to its gateway. Is a person certain to be asked before the agent uses it? Name one further effect of `auto`.
4. A logger records `evaluated_permission` from each `agent.custom_tool_use` event and finds it missing every time. Give the cause.

**Solutions**

1. Both parts change. An MCP server here is an AgentCore Gateway, identified by its ARN. Credential vaults are unavailable, and the gateway holds the credentials for its tools. The gateway also sets the tool names.
2. The request returns a 400 error. Web fetch and web search are not available, and naming either one in `configs` fails even when the entry turns the tool off.
3. No. The toolset's policy covers tools that the gateway adds later, so under `auto` the new tool can run without approval. In addition, `auto` can cause extra model requests for evaluating a call, and the Charges section of AWS's guide to Claude Managed Agents explains how AWS charges for them.
4. None of the agent's custom tools has a `permission_policy`. Setting one on at least one custom tool is the condition for the events to carry the field.